**Which model checks permissions in Claude Code's auto mode?**

*In auto mode there's a classifier making permission calls. What model is it, and can it switch partway through my session?*

Claude Code 2.1.210, released on July 14, 2026, made auto mode's permission classifier default to Sonnet 5 for external sessions. The release described two further steps: the choice is validated on the session's first request, and it is then pinned for the session. Pinning answers your second question, since the classifier model is fixed for that session once it has been validated. Note the conditions: Sonnet 5 was named as the default, and the change was stated for external sessions.